**What the Intapp Celeste connector does with records**

The Intapp Celeste connector, listed on the Claude Marketplace, lets a user act on records from inside Claude. Its listing names three operations: searching for records, creating them and updating them. These operations apply across the Intapp Celeste portfolio of products. The listing also says the work comes with "secure, compliant retrieval", which is its own wording for how records are fetched through the connector.